**Does an existing stream handler need rewriting?**

A team with working code for standard Claude tool-use streaming can keep its event handling when it stops the API from buffering tool input. The same `input_json_delta` events arrive, and the same concatenate-then-parse steps assemble them. What the team must revisit is the belief that the final string always parses, since in this mode the server performs no validation on the fragments it sends. A guarded parse covers that gap. The mode in question is fine-grained tool streaming, turned on by setting `eager_input_streaming` to `true` on a user-defined tool.